Kofi builds mobile apps and has been stuck for an hour on a Claude Code configuration that won't take effect. He has reread the same files several times and would prefer that Claude investigate the problem with real evidence.

The `/debug [issue]` command in Claude Code does this. It turns on debug logging for the current session, then prompts Claude to diagnose the problem using the log output and the settings paths. Kofi puts a description of his problem in place of `[issue]`:

```
/debug my project setting isn't taking effect
```

This command differs from inspection commands such as `/hooks`, `/mcp`, and `/status`, which show the active hooks, MCP servers, and settings sources for Kofi to read himself. With `/debug`, Claude does the diagnosing.